Two questions settle whether stored files can be used in a Claude project: which platform hosts it, and which API consumes the file. The model is not a third question for availability, since every listed pairing includes all models, although a model cited with a `file_id` in a Messages request has to support that file type. Only one pairing is absent, Managed Agents on Microsoft Foundry (hosted on Anthropic). This pattern describes the availability of the Files API.